# A Finance Day with Claude: Timeline

Anthropic's Claude product overview illustrates finance work with three scenarios set across one day. The company names and figures are sample data.

**8:00 AM: comps table before a meeting.** The user asks for the latest earnings transcript and 10-Q filing for a company called Dunhollow. Claude pulls the transcript and filing, extracts guidance and KPIs, and builds a comps table in Excel against five peers. The deliverable is a PowerPoint slide with that table behind it.

**11:00 AM: regional reconciliation.** Regional actuals exports arrive in different formats. Working in Claude for Excel, Claude reads the NA and EMEA actuals, converts EMEA at the July average of 1.088, consolidates them into one summary, and flags three variances for review.

**12:00 PM: H2 budget.** The request is "Roll the H2 budget with the new headcount plan." Claude finds two plans in the folder and asks which is the plan of record, since v3 is newer but v2 still carries the contractor lines. Told to use v3, it opens headcount-plan-v3.xlsx, re-phases H2 in Claude for Excel, and flags every changed cell with notes.

**How review works.** Anthropic states that Claude's changes in Word and Excel appear as tracked edits or highlighted cells so the user can check them. The company also says Claude cites sources and, if the user prefers, asks before acting.

**What carries over.** Three features keep the user from starting over. Memory retains context from past conversations, Projects organize context, instructions and files by project, and Instructions for Claude set preferences for every conversation. Claude can also repeat a saved skill the user's way.